**Samples Validation reference in the Zoom plugin's Scribe skill**

"Samples Validation" is a reference file in the Scribe skill of the Zoom plugin, a partner-built Claude plugin kept in the anthropics/knowledge-work-plugins repository on GitHub. It was validated against four kinds of material: the official quickstart at https://github.com/zoom/scribe-quickstart/, the official docs pages under `docs/ai-services/`, the AI Services OpenAPI inventory at `api-hub/ai-services/methods/endpoints.json`, and two Zoom blog posts, `introducing-zoom-ai-services` and `voice-insights-modernize-customer-support-with-scribe`.